Fundamentals covering 30+ years, filings from 50+ countries, and the SEC's 10-K, 10-Q and 8-K forms are among the materials that one financial research entry in the Claude marketplace says it holds. Broker research, sentiment signals and transcripts of earnings calls appear on the same list. The entry making this claim about its coverage is Bigdata.com.